Halfway through connecting her bank to Claude, a new mother stepped away to settle the baby, came back much later, and closed the bank window herself. Now the bank isn't in her list.

The list is the linked accounts screen in Personal Finance, Claude's US-only beta on Pro, Max, and Ultra plans. Her first move is to wait a minute or two and open Personal Finance again. If the bank still isn't there, Claude didn't save it and she needs to link it once more. On the second attempt, she should finish within 10 minutes, leave Plaid open instead of closing it herself, and return to Claude right away. Plaid is the network where she picks the bank, signs in, and chooses which accounts to share.